**Can I call the text editor tool `file_editor` in my Claude request? And why is there a date in the examples?**

Use the name Anthropic gave it: `str_replace_based_edit_tool`. The text editor tool is Anthropic-defined, and you provide it to Claude as an entry in the `tools` array of a Messages API request. That entry has two identifying fields. The `name` is `str_replace_based_edit_tool`, and the `type` is a versioned string that selects the version of the tool, such as `text_editor_20250728`. That version string is what you have been seeing. In the Python SDK the argument to `client.messages.create` looks like this:

```python
tools=[
    {
        "type": "text_editor_20250728",
        "name": "str_replace_based_edit_tool",
    }
]
```

The version matters for options: `max_characters` works only with `text_editor_20250728` and later.